**Customer-managed key and bucket: lasting choices in EFS setup**

A customer-managed key and a customer-owned bucket both create commitments when Enterprise Frontier Safeguards (EFS, in beta) is turned on for a Claude Platform workspace. Attaching the key is permanent, so read the limitations of customer-managed keys before saving. The bucket becomes tied to the organization once a workspace uses it, and that tie should be treated as permanent. For a Google Cloud Storage bucket, read the guidance on using it in a workspace before saving as well.